To learn what a Chilean public tender demands, a user may want its bases (the tender documents), annexes and forum read, and may want answers backed by citations. The Masnet plugin in the Claude marketplace meets both needs with its masnet-bases-y-kim skill, which reads those requirements and directs questions to the Masnet document assistant that responds with citations, named KIM.